**Questions and answers on adding Revalidata Contracts to Claude**

*Where is the plugin listed, and under what name?*
The Claude plugin marketplace carries it at claude.com/marketplace/plugins/prism-mcp. The title is Revalidata Contracts and the subtitle is "Revalidata – Contract Deadline Reader". The address uses the name `prism-mcp` rather than Revalidata.

*What is it for?*
The description opens with the sentence "Give your AI agent a contract reader." Revalidata reads contracts and lists the deadlines it finds, with the caution that it can miss dates.

*What kind of integration is it?*
It is a remote MCP server. MCP stands for Model Context Protocol, and a server of this kind supplies tools that an AI agent can call. Sign-in is handled with OAuth.

*Which tools does the server provide?*
There are eight, and every name begins with `prism_`:

```
prism_buy_credits
prism_get_account
prism_get_contract
prism_list_contracts
prism_review_contract
prism_send_feedback
prism_unlock_contract
prism_upcoming_deadlines
```

Four of the names end in `contract` or `contracts`. The other four are `prism_buy_credits`, `prism_get_account`, `prism_send_feedback` and `prism_upcoming_deadlines`.

*How much does it cost?*
Pricing is per contract. The first 3 contracts are free, and from the fourth onward each one is $0.50. Someone with three contracts pays nothing, someone with four pays $0.50, and someone with five pays $1.00.